Something looks inconsistent to the developer of a Ruby translation queue for product manuals. One server error from the Claude API was tried again, another was not, and the pauses between attempts varied in length.

Two response headers steer retries in the Anthropic Ruby SDK. The first, `x-should-retry`, decides whether to retry. It carries `true` or `false`, and when a response includes it, the SDK follows it instead of the status code. A 5xx response is normally retried, but one marked `x-should-retry: false` is not.

The second, `retry-after`, decides how long to wait. Between attempts, the SDK pauses for as long as that header says; otherwise it uses a short exponential backoff, a delay that grows with each attempt. The default limit is two retries, or three attempts in all.